**Which Zoom sample repos did the virtual-agent skill in the Zoom plugin get checked against?**

Two of them, both published by Zoom on GitHub. The Zoom plugin is a partner-built Claude plugin in the anthropics/knowledge-work-plugins repository, and its virtual-agent skill includes a samples-validation reference that lists the repositories it validated:

- https://github.com/zoom/virtual-assistant-android-sample
- https://github.com/zoom/virtual-assistant-iOS-sample

One covers Android and the other covers iOS. Note that the repository names say "virtual-assistant" even though the skill and Zoom's docs call the product "Virtual Agent". The reference records the patterns these samples confirm, along with caveats about where they contradict the docs.